# Dialogue: turning off thinking on Claude Sonnet 5.5

**Junior engineer:** My Claude API request to Claude Sonnet 5.5 comes back with a 400 error. It includes `thinking: {type: "disabled"}`.

**Senior engineer:** Claude Sonnet 5.5 rejects that setting. `"disabled"` turns thinking off, and the Models API tells you which models take it. Each model has a `capabilities` object, and for Claude Sonnet 5.5 it reports these values:

```text
thinking.types.disabled.supported        false
thinking.types.between_tools.supported   true
```

**Junior:** What is the second one?

**Senior:** It reports whether the model accepts `thinking: {type: "between_tools"}`, which turns off up-front thinking. For either flag, `false` means the model rejects that setting with a 400 error. Claude Sonnet 5.5 accepts `"between_tools"`.

**Junior:** So if I switch to `"between_tools"`, the request is certain to work?

**Senior:** No. A `true` flag doesn't stop the API from rejecting the request for some other reason. An effort level that the model doesn't allow with `"between_tools"` is one example, so look at your effort setting if the error persists.

**Junior:** Does the same caveat apply to `"disabled"` on a model that reports `true`?

**Senior:** It does. That model may have an effort level it doesn't allow with thinking off, and then the request can fail.

**Junior:** Last question. Can I read `thinking.types.disabled.supported: true` as proof that a model can think and lets me switch that off?

**Senior:** You can't. A model that doesn't support thinking also reports `true` there. The flag says only whether `"disabled"` is accepted.